`jsrsasign` is the library that the Zoom plugin for Claude uses in its Node.js example for creating a Zoom Meeting SDK JWT signature. The payload carries `sdkKey` (the SDK Client ID), `mn` (meeting number), `role`, `iat` (30 seconds ago), `exp` (2 hours after `iat`) and `tokenExp` (same as `exp`). Header and payload are JSON-stringified and signed with HS256 using the SDK Client Secret.

```javascript
const KJUR = require('jsrsasign');

function generateSignature(sdkKey, sdkSecret, meetingNumber, role) {
  const iat = Math.round(Date.now() / 1000) - 30;
  const exp = iat + 60 * 60 * 2;
  const payload = {
    sdkKey: sdkKey,
    mn: meetingNumber,
    role: role,
    iat: iat,
    exp: exp,
    tokenExp: exp
  };
  const header = { alg: 'HS256', typ: 'JWT' };
  return KJUR.jws.JWS.sign('HS256',
    JSON.stringify(header),
    JSON.stringify(payload),
    sdkSecret
  );
}
```